Instant search in the browser comes from MiniSearch, while filtering is handled server-side by DynamoDB queries against global secondary indexes (GSIs). Caching and optimistic updates come from React Query, which works alongside an API client built on fetch. That is the data access design an autonomous coding agent is told to implement for Canopy, a JIRA-like sample application, in `prompts/canopy/BUILD_PLAN.md` of Anthropic's archived AWS re:Invent 2025 demo repository.